**Question:** Our logs show a stop reason I've never handled: `model_context_window_exceeded`. Where did it come from, and what's it for?

**Answer:** Anthropic added it to the Claude Platform on September 29, 2025. A stop reason is the value that reports why Claude stopped generating a response, and `model_context_window_exceeded` was introduced as a new one on that date. Its purpose was to let you request the maximum possible tokens without calculating the size of your input. Code written before September 29, 2025 could not have known about this value, which probably explains the missing branch. Add it to the list of stop reasons that your application recognizes.